Files keep landing in a video-captioning company's bucket, yet Anthropic still lists it as unhealthy. The developer has left the ticket open until an all-clear message comes in.

Two details of customer-owned storage on the Claude API explain this. First, `status.healthy`, returned by `GET /v1/organizations/external_storage/{external_storage_id}` with the `anthropic-beta: efs-2026-10-01` header, reflects Anthropic's daily check. It usually holds at `false` until the next check passes, even after a fix. Second, successful writes don't guarantee a pass. A changed setting, such as a lifecycle rule added to the bucket, fails the check too, so the developer should review recent configuration changes.

The all-clear he expects is `external_storage.recovered`, an event from organization webhooks (beta). It might never arrive, so the ticket shouldn't depend on it. He should get the bucket again about a day after `status.last_checked_at` and read the status himself.